`configs` is the array of per-tool overrides in `agent_toolset_20260401`, the built-in toolset of Claude Managed Agents. Each entry replaces the defaults for one tool and has this shape:

```
{ "name": "...", "type": "...", "enabled": bool, "permission_policy": {...} }
```

The `name` field says which tool the entry targets, for example `bash` or `web_fetch`. `enabled` turns that tool on or off, and `permission_policy` governs whether its calls need approval. Entries for `web_search` and `web_fetch` additionally accept web settings.